**`max_items` in `anthropic_beta_external_storages`**

`max_items` is an optional Number argument of the `anthropic_beta_external_storages` data source in the Anthropic Terraform provider. It sets the maximum number of External Storage items to fetch. When it is unset, or when it is set to 0, the data source fetches all items. The block below fetches at most 25.

```hcl
data "anthropic_beta_external_storages" "limited" {
  max_items = 25
}
```